"Study Mode" is a homework support feature in Solvely, the learning companion that Solvely.ai built with Claude. It walks a student through each step of a solution the way a tutor would. As Anthropic's case study of the company describes it, the feature fosters genuine understanding rather than just answer-checking.